A fresh, different environment is what a continued Claude API turn gets if one identifier is forgotten. Say code execution produced a data file, the API then paused the turn with `pause_turn`, and the application resent the messages and tools only. The request runs in a new container without that file. Preserving it requires reading the ID from the paused response's `container` and including it in the continuation request.